Real-time user interactions and high-volume processing have a requirement in common: responses must come back as fast as possible. When speed outranks other concerns in this way, the selection among Claude's Opus, Sonnet and Haiku families lands on Claude Haiku. The trade-off is that this family targets quick, cost-efficient responses and not the highest level of intelligence.